**`projects["<path>"].hasTrustDialogAccepted` in the debug log**

`projects["<path>"].hasTrustDialogAccepted` is a key for `~/.claude.json` that Claude Code writes, in its exact form, to the debug log when folder trust is missing. This happens for an agent file in a project's `.claude/agents/` directory or an `--add-dir` directory's `.claude/agents/`. Until you trust the folder that file came from, Claude Code skips every inline MCP server defined in it. The trust check dates from v2.1.238.